**Can I see which OTLP protocol Office agents monitoring used before an admin changed it?**

Look at `previous_otlp_protocol`. When an organization's Office agents OpenTelemetry monitoring export settings are updated, the Claude Compliance API records an activity of type `org_office_agents_otlp_settings_updated`, which you list through `GET /v1/compliance/activities`. That activity can include two protocol fields, `previous_otlp_protocol` and `new_otlp_protocol`. Both are optional strings that may also be null, so your parser should handle a missing or null value for either one. To fetch only these events, filter by type:

```
GET /v1/compliance/activities?activity_types[]=org_office_agents_otlp_settings_updated
```